Tomás maintains a large monorepo and wants his terminal to answer one question: what share of the model's entire context window is filled? A Claude Code status line script can show it, using the JSON session data that arrives on stdin. The ready-made field `context_window.used_percentage` isn't the right one for him, because in a local session it is measured against the auto-compact window, and against `context_window_size` only when auto-compact is off. For the full window, he calculates `total_input_tokens * 100 / context_window_size` himself:

```bash
#!/bin/bash
input=$(cat)
PCT=$(echo "$input" | jq -r '.context_window | (.total_input_tokens * 100 / .context_window_size) | floor')
echo "full window: ${PCT}%"
```

With 15,500 input tokens and a `context_window_size` of 200000, the result is 7.75, which the script rounds down to 7.